**Anthropic emails an export when a personal Claude account closes, so I don't need to bother doing my own first, do I?**

Run your own before the account closes. The export emailed at closure may be missing some newer chats or their messages, and you can't repeat it the way you can an ordinary export. While the account is open, go to Settings > Privacy on the web app or Claude Desktop and click "Export data".

If the account has already closed and the emailed link has expired or won't open, contact Support soon. Once the account's data is deleted, the export can't be sent again. An owner of your organization may need to reach out to Support for you.